**A colleague told me the Abacum plugin for Claude has something to do with skills. Is that true, and what are the tools called?**

Your colleague is right. The Abacum plugin's page in the Claude marketplace lists two skill tools, `abacum_list_skills` and `abacum_load_skill`. As the names indicate, one is for listing skills and the other is for loading a skill. They are two of the plugin's 24 tools, all of which carry the `abacum_` prefix. The other tools include `abacum_execute_sql`, `abacum_get_scenarios` and `abacum_get_variance_analysis`. Abacum is a business planning platform, and the plugin as a whole lets Claude answer questions about your business from your Abacum data.